An organization that first enabled Anthropic's Compliance API two years ago should expect about two years of event history, even though retention runs to 6 years, because earlier activity is not backfilled. Going forward, each event can be queried within 1 minute of happening. Older entries can still turn up if the organization is enrolled in Access Transparency, since Access Transparency events get recorded while the Compliance API is off as well. These rules describe the Activity Feed, the Compliance API's record of who did what and when.